A request-boundary cut is an accepted cut point for keep-tail compaction, the Claude Messages API beta that summarizes older messages and resends newer ones unchanged. The cut sits at the end of a request the application already made. The compaction request receives exactly that earlier request's `messages`, and everything added to the history since then is kept and sent after the summary block. For applications that return thinking blocks on a model with preserved thinking, this placement meets the condition that limits where the cut can fall; the remaining conditions for kept thinking still apply.